**Q: Egress policy is applied for the Agent Proxy. What changes in the runner pod spec?**

A Claude Code self-hosted runner that uses the self-hosted Agent Proxy (public beta) on Kubernetes needs four additions to its pod template: the `egress: agent-proxy` label that the `claude-runner-egress` NetworkPolicy selects on, the DNS settings, a hosts entry for the proxy, and the `net.ipv4.ping_group_range` sysctl.

```yaml
metadata:
  labels:
    egress: agent-proxy
spec:
  dnsPolicy: None
  dnsConfig:
    nameservers: ["127.0.0.1"]
  hostAliases:
    - ip: <proxy-ip>
      hostnames: ["<proxy-host>"]
  securityContext:
    sysctls:
      - name: net.ipv4.ping_group_range
        value: "1 0"
```

Fill in your proxy's IP address and host name. The `sysctls` entry goes in the same pod-level `securityContext` that holds the runner's non-root settings.